**Q: Just started with async tools on the Claude API and added `wait_20261101`. It's a client tool like bash, so it takes the usual extras such as examples and strict mode, right?**

The wait tool is a special case. Tool definitions have six optional properties: `cache_control`, `strict`, `defer_loading`, `allowed_callers`, `input_examples` and `eager_input_streaming`. On `wait_20261101`, only `cache_control` is accepted, and it sets a prompt-cache breakpoint at that definition.

Any of the remaining five makes the Claude API return a 400 error. That covers the two you mentioned, `input_examples` and `strict`, even though the bash tool accepts both. If your code builds tool definitions from a common template, give the wait tool its own path so that those fields never reach it.